**URL, file ID or base64 on the Claude API**

URL, file ID and base64 are the three ways to send Claude an image or a PDF, and they are best considered in that order. URL applies when the file has a public address. File ID applies when there is no public address and the file is large or goes in many requests; the file is uploaded once with the Files API, which returns the ID. Base64, which writes the file itself into the request as text, covers every remaining case.